A developer on an inventory dashboard pipes Claude API responses through small converters: one to produce YAML for reading, another to put each record on its own line. If she makes the calls with the Anthropic CLI, `ant`, the global `--format` flag chooses the output shape directly.

It accepts seven values: `auto`, `json`, `jsonl`, `yaml`, `pretty`, `raw` and `explore`. `auto` is the default and means indented JSON. `explore` opens an interactive TUI, a text interface inside the terminal.

```sh
ant models list --format json
ant beta:agents list --format jsonl
```

Two conditions affect her choice. At a terminal with no `--format`, list and retrieve commands open `explore`, so she names a format when she wants printed output. In scripts, lists and streams should be read as `jsonl`.